**Three workspaces, one encryption key, and a developer's question**

*Hi all, my team has staging, production and analytics workspaces on Claude Platform. I write most of our integration code, so I figured I'd hook up our AWS KMS key for the whole org myself. Can I?*

That depends on your role, and it won't be a single organization-wide switch. Attaching a customer-managed key (a key you hold in your own key management service, which Anthropic uses to encrypt your data) requires the Organization Admin role. If you don't have that role, someone who does has to do it.

The attachment is also made per workspace in the Claude Console. If all three workspaces should use the key, it gets attached three times, once to each.